"Take the confirmed set as given" is an instruction to Claude in the account-only systems rules of Anthropic's Claude for Financial Advisors plugin. The confirmed set is the group of accounts the advisor said belong. Four prohibitions follow. Claude is never to add an account because its owner's name matches, and never to drop one because its title looks different. It is never to widen a single account the advisor named to its household, and never to narrow a household to one account.